The MCP-UI approach and the OpenAI Apps SDK approach were brought together in a single proposal on 2025-11-21. That unification became the foundation of MCP Apps, the official extension for interactive user interfaces over the Model Context Protocol (MCP). Anyone tracing where MCP Apps began should look up that proposal by its number, SEP-1865.